# Troubleshooting: finding your way around a Claude Code terminal session

These entries cover the Claude Code CLI. Commands that begin with `claude` run in the terminal, and commands that begin with `/` run inside Claude Code once it has started.

**I typed `/clear` and want the earlier conversation back.**
`/clear` starts a new conversation. Type `/resume` to return to the previous one.

**I closed Claude Code and want to carry on where I stopped.**
Go to the project directory and run:

```bash
claude -c
```

This continues the most recent conversation in the current directory.

**`claude -c` did not open the conversation I wanted.**
The `-c` flag is tied to two things: the most recent conversation and the current directory. Check which directory the terminal is in, or run `claude -r`, which resumes a previous conversation.

**I cannot remember a command's name.**
Type `/help` to show the available commands. Typing `/` alone shows the commands and skills available to you, and Tab completes a command.

**I want to reuse something I typed earlier.**
Press ↑ for command history.

**I pressed Tab expecting the permission mode to change.**
Tab is for command completion. The shortcut that cycles permission modes is `Shift+Tab`. The permission mode sets which actions Claude can take without asking you first.

**I pressed Ctrl+D once and Claude Code is still running.**
The keyboard exit is Ctrl+D pressed twice. Typing `/exit` also leaves Claude Code.